# Checking a plugin marketplace before it reaches claude.ai

A plugin marketplace is a directory whose `marketplace.json` file declares a set of plugins, and claude.ai brings those plugins in by synchronizing the marketplace. Anthropic's Plugins API offers a dry run of that step. Validate Plugin Marketplace Archive, at `POST /v1/organizations/plugin_marketplaces/validate_archive`, takes the directory as an uploaded `.zip` and tells you whether it would synchronize. The marketplace is neither connected nor stored.

The response answers three questions: whether `marketplace.json` is well-formed, which plugins a synchronization would skip and for what reason, and which plugins carry warnings. An upload that cannot be read as a marketplace still gets an answer in this form. The endpoint does not refuse it, and the report comes back with `valid: false`.

Plugins whose source lies outside the marketplace get partial coverage. The validator fetches such sources from GitHub anonymously, so a private one appears as not found or as needing a GitHub sign-in. Sources on other hosts are not fetched at all, and the report notes that they will be checked when the marketplace actually synchronizes.

The call is also transient. It adds nothing to the Compliance API activity feed, and the `BetaPluginMarketplaceValidationReport` object it returns is a report rather than a stored object, so none of it can be retrieved later. A caller who wants the result again has to keep the response.

Only Claude Enterprise organizations can use the Plugins API, this endpoint included. Claude Platform (Claude Console) organizations cannot, and neither can organizations that have HIPAA readiness enabled.